**Can I just log in with my own Amplitude account when I hook it up to Claude Tag? It's quicker.**

Don't use your own account. When you add Claude Tag's Amplitude connector through **Sign in to Amplitude as Claude**, sign in as an Amplitude user created only for this connector, with an address like `claude@yourcompany.example.com`. The connector isn't personal to the admin who set it up. Any member of a channel where it's on can ask Claude to use it, and Claude then works with the signed-in user's access. If that user is you, every member of those channels can reach whatever your Amplitude account can reach. Create the dedicated user first, then run the sign-in.